Delegation in a hierarchical multi-agent system can run more than one level deep without the top-level supervisor agent knowing about it. According to Anthropic's guide "Building Effective AI Agents", a specialist agent may pass work to further agents below it, and that group is abstracted away from the supervisor's view. The single point of contact between the supervisor and the group is the subagent team leader.